`registry.npmjs.org`, `registry.yarnpkg.com` and `crates.io` came under new limits for commands that Claude runs in Cowork, as of Claude Desktop v5.11492.0 (2026-11-12). Downloads and `npm audit` kept working on these hosts, while publish, login and other requests were refused. The limits did not affect third-party deployments or tasks whose Domain allowlist is set to "All domains".